**Sending `server-side-fallback-2026-07-01` on my Claude Fable 5.2 calls from Ruby. Is the header alone enough to get a backup model after a refusal?**

The header is half of it. The server-side refusal fallback for `claude-fable-5-2` needs both that beta header and a `fallbacks` list naming the model to use, and the two travel on the Anthropic Ruby SDK's beta messages call:

```ruby
message = client.beta.messages.create(
  model: :"claude-fable-5-2",
  max_tokens: 16000,
  fallbacks: [{model: "claude-opus-4-8"}],
  messages: [{ role: "user", content: "Draft a release announcement" }],
  betas: ["server-side-fallback-2026-07-01"]
)
```

In this example Claude Opus 4.8 is the fallback. Keep the call on `client.beta`, since `betas:` isn't valid on the non-beta path. This setup applies only to providers that support server-side fallbacks.